**Separating a session's end from a real failure**

A podcast production pipeline lets an agent call an audio-trimming function written in Go. The developer treats every error from the tool-execution loop as a crash, so the on-call phone also rings when a session has simply been terminated.

The session tool runner for Claude Managed Agents in the Go SDK (beta) runs allowed custom tool calls and is driven by ranging over `runner.All()`. One error is filtered out:

```go
for _, err := range runner.All() {
    if err != nil && !errors.Is(err, anthropic.ErrSessionTerminated) {
        panic(err)
    }
}
```

`runner` comes from `client.Beta.Sessions.Events.NewToolRunner`. An error matching `anthropic.ErrSessionTerminated` under `errors.Is` is ignored. Every other non-nil error counts as a failure. This snippet panics on it, and the pipeline can put its alert in that same branch.